**Q: How do I confirm my new Claude Code policy didn't break anything for Claude Desktop on third-party? If no error pops up, am I in the clear?**

Deploy the new Claude Code managed settings to a test machine first, then start a new Code session on it. Look for a message that begins `Your organization's policy isn't fully applied`. If it appears, look into the policy status on the device or on the remote host. A quiet session doesn't prove that all is well, though: even with no message, Claude Code can still leave out part of your policy.